Sofia, a cloud engineer at a retailer, watches her test user sign in to Claude Code through the company's new server without a hitch. She is ready to mark the rollout ticket done, though nothing has yet been asked of a model.

A successful login to Claude apps gateway doesn't test the upstream, the model provider to which the gateway forwards requests. Amazon Bedrock and Google Cloud's Agent Platform instance credentials resolve on the first request. Her config leaves `auth` empty, which uses the AWS default credential chain:

```yaml
upstreams:
  - provider: bedrock
    region: us-east-1
    auth: {}
```

After `/login`, Sofia should send a prompt in the Claude Code session. For Bedrock, the AWS principal needs `bedrock:InvokeModel` and `bedrock:InvokeModelWithResponseStream` on both the `inference-profile/us.anthropic.*` and `foundation-model/anthropic.*` ARNs, and Anthropic's one-time use case form must be submitted for the account.